Two days after deciding to get fitter, a retired bus driver in Arizona named Walt asks Claude for Android how his daily step count compares week over week. The answer covers very little, and he suspects a fault.

The likely cause is timing. Claude for Android analyzes fitness patterns using Health Connect, the Android platform that gathers data from fitness apps and wearables, and Walt only just began using it. When someone has recently started using Health Connect, there may not be enough historical data for trend analysis. Walt can keep his fitness apps connected to Health Connect and ask about trends again once more history exists. Claude can't fill the gap itself, because it reads health data but cannot write or modify entries. The feature is in beta for US users on Pro, Max, and Ultra plans with Android 14 or later.